A librarian named Daniel tests a reference assistant on questions that all require looking something up. It passes every one. In daily use, though, it also runs a search when someone merely says hello.

The "Both-directions coverage" check in the eval-audit-and-sweep skill's audit checklist, from Anthropic's "Picking the Right Model" workshop, explains the gap. An eval that tests a decision or behaviour needs both the positive and the negative case. An eval for "does the agent search when it should" also needs "does the agent *not* search when it shouldn't", because otherwise a model that always searches scores perfectly. In the checklist's words, "One-sided evals produce one-sided optimisation." Claude is told to apply the same check to refusals, tool use, escalation and similar two-sided behaviours. Daniel's set needs cases where the correct move is not to search.